**Manual takedown in the MCP Registry**

Manual takedown is the ability of the MCP Registry maintainers to remove spam or malicious servers by hand. The MCP Registry is the official metadata repository for publicly accessible Model Context Protocol (MCP) servers and is currently in preview. Takedown is one of its spam prevention mechanisms, together with namespace authentication requirements and with character limits and validation on free-form fields. The registry's Moderation Policy gives the details on what content is removed.